**I have the Claude Tag Admin permission. Doesn't that automatically let me add channel managers?**

The permission alone doesn't cover it. Your custom role must also set **Identity & Access** to **Can manage**. With both in place, a Claude Tag admin can add and remove channel managers, who are the members of a Claude organization named to set up specific Slack channels without holding the Owner role.

The **Claude Tag Admin** permission, available on the Enterprise plan, lets you manage bundles, choose where they apply, and edit workspace and channel settings. If adding or removing channel managers is part of your job, check the **Identity & Access** setting on your custom role.